`setup/agent-config.ts` holds the agent's entire identity in the Chat SDK × Claude Managed Agents quickstart: its name, model and system prompt. After the file is edited, this command pushes it onto the existing agent as a new version:

```bash
npm run update-agent
```

Re-running `npm run setup` is the wrong way to apply an edit, because it would create a duplicate agent.